Devon, Primary Owner of a Claude Team plan at an architecture studio, uploads the studio's plugins by hand as ZIP files. One of them shipped with a file that should never have been included, and it sits in several earlier versions.

Since Claude keeps every version of an organization plugin, Devon has to replace the plugin. In a manual marketplace, meaning one filled by uploads, that takes three steps:

1. Open Organization settings > Plugins & skills and delete the plugin from the "Inventory" tab.
2. Upload the fixed plugin.
3. Set the plugin's access again.

The last step is easy to forget. Until Devon completes it, the new upload falls back to the marketplace's default access, which may differ from the audience he had chosen before. Had the stray file held a password or key, he would change that credential first.